**Q: I'm new to Claude and, honestly, generic feature tours lose me. I'd rather hear which parts are relevant to my job. Does anything tailor itself like that?**

Try Explore what Claude can do for you, on Claude Academy. It's meant for people who are new to Claude, and it works from your role: you tell Claude what you do, and you get a personalized guide to the capabilities that will matter for your work. A teacher, for instance, would give that role and receive a guide oriented to teaching work. It sits in the "Start here" part of the "Claude for personal use" collection.